**Q: How concrete should claims in a grant proposal be? An example would help.**

Very concrete. The drafting reference for grant-rfp-writer, a skill in Anthropic's Small Business plugin, says "Numbers with sources beat adjectives, always." It compares two sample sentences. The weaker one is "We have extensive experience serving at-risk youth." The stronger one is "Since 2019 we have served 380 students annually across four school districts, with 71% advancing two grade levels in reading within twelve months." The first scores below the second, which supplies a start date, counts and a measured outcome. The figures must be real, since the same skill forbids fabricating program outcomes.